**We've run self-hosted Claude Code runners for a while. Planning the layout behind a self-hosted Agent Proxy now: can the runners share a host with the orchestrator?**

Keep them apart. Behind the self-hosted Agent Proxy, which is in public beta, use on-demand runners, and launch each one on a host other than the one running the orchestrator that starts it. The separation keeps the environment secret off the runners.

Before settling on that layout, find out whether your runners have to register directly. One situation that calls for direct registration is a wrapper script that runs `decode-token`. Make that check first, and apply the deployment hardening steps for self-hosted environments as well.